**Where artifact app policy keys go on macOS and Windows**

`com.anthropic.claudefordesktop` is the macOS domain for Claude Desktop's device policy (MDM) keys that control artifact apps (beta). Use it in a computer-level profile; if a computer-level and a user-level profile both set a key, the computer-level value applies. `HKLM\SOFTWARE\Policies\Claude` is the location on Windows. Once `HKLM` holds a Claude value, Claude ignores values under `HKCU`, so keep all Claude keys in `HKLM`.